**What a model knows and how much it thinks: Claude Opus 4.7 in context**

Two separate properties shape the answers of a Claude model. The first is fixed by training, and the second is influenced by the request.

*Knowledge.* A reliable knowledge cutoff marks the date through which a model's knowledge is most extensive and reliable. For Claude Opus 4.7 that date is January 2026, and its training data cutoff falls in the same month. The four models of the current lineup all reach further. Claude Fable 5.2 and Claude Haiku 5.5 are reliable through June 2026, while Claude Opus 5.6 and Claude Sonnet 5.6 extend to October 2026. Material supplied in a request to Claude Opus 4.7 can be text or images, and the reply is text.

*Thinking.* Claude Opus 4.7 uses adaptive thinking, in which the model itself decides how much to think and the effort parameter steers that decision. Earlier models offered extended thinking, a manual mode in which the developer sets `budget_tokens`. The two terms name different mechanisms and shouldn't be swapped. Adaptive thinking also appears under two labels: plain "Adaptive" for Claude Opus 4.7 and Claude Haiku 5.5, and "Adaptive (always on)" for Claude Fable 5.2, Claude Opus 5.6 and Claude Sonnet 5.6.

*Effort defaults.* A Claude API request that leaves effort unset gets the model's default. Claude Opus 4.7 shares the default `high` with Claude Fable 5.2. Claude Opus 5.6, Claude Sonnet 5.6 and Claude Haiku 5.5 start from `medium`. Consequently, a request that omits effort runs at `high` on Claude Opus 4.7 and at `medium` once its model changes to Claude Opus 5.6. Where a model has no default effort value listed at all, the effort parameter isn't supported on that model.